Where in a PHP event loop should paused tool calls of a Claude Managed Agents session be answered? At the event of each call. When an `agent.tool_use` or `agent.mcp_tool_use` event arrives with `$event->evaluatedPermission === 'ask'`, the loop sends its allow or deny decision right there, one call at a time. The session may also report that it has gone idle because it is waiting on your code. That idle event is a reason to keep streaming, and it is recognizable by its stop reason: a `session.status_idle` event whose `$event->stopReason->type` equals `requires_action`.